**Giving users a private marketplace's plugins in Claude Desktop on 3P**

To deliver plugins from a private marketplace in Claude Desktop on third-party (3P), the administrator lists that marketplace in `allowedPluginMarketplaces` and supplies a marketplace credential. A user who adds a marketplace themselves gets an error if its host refuses access or the address is incorrect. Versions before 20.24353.0 show "This marketplace could not be accessed. Private repositories are only supported using the GitHub owner/repo format." From 20.24353.0 on, the wording is "Repository not found or not accessible."